An Enterprise Frontier Safeguards (EFS) Safety Case needs filtering before a platform lets a customer see it. The user profile named in the case doesn't guarantee that every listed message belongs to that customer, since messages from other customers can be listed as well. The platform keeps the messages it sent with that customer's user profile and removes all the rest. Looking up each message ID in the platform's log of message IDs shows which customer a message belongs to.